Windows Error Reporting keeps a report for each crash or hang, and an admin can use those reports to investigate Office problems that occur with Claude for M365. They exist on Windows only and are stored in one of two folders.

For the signed-in user:

```text
%LOCALAPPDATA%\Microsoft\Windows\WER\ReportArchive
```

For the whole machine:

```text
C:\ProgramData\Microsoft\Windows\WER\ReportArchive
```